Suppose `claude -p` runs report `Skipping connection (recent failure cached...)` for a plugin's stdio MCP server and you want a retry sooner than 15 minutes. Open an interactive Claude Code session that matches those runs in four respects: plugin loaded, machine, operating system account and `CLAUDE_CONFIG_DIR` value. The next `claude -p` run attempts the connection after the server has connected in that session, where you reconnect it through `/mcp`.